**Decision guide: which lookup to ask Pine Labs Payments Assistant for**

Pine Labs Payments Assistant is a Claude marketplace plugin that answers plain-language questions about a connected Pine Labs merchant account. The best way to phrase a request depends on what you are looking for and which identifier you hold.

**You need one order.** Give either the Pine Labs order ID or your own merchant reference. Both are accepted, and the plugin shows the full status and the payment-method breakdown.

**You need one transaction.** Supply its ID and ask for a transaction search.

**You need many orders or refunds.** State a date range, and the plugin pulls the orders and refunds within it.

**You need to explain a payout.** Ask about the settlement. If you have its UTR, the identifier used for settlement lookups, quote it; otherwise give a date range. The plugin checks settlement status, amounts and which transactions belong to the payout.

**You need to check payment links.** For a single link, ask for its details and current status. For several, request a report over a date range.

**You need recurring payment records.** Say which of three kinds you mean: subscription plans, subscriptions or subscription presentations. Then narrow the review with any of the four filters, which are status, frequency, amount and date.